The `aud` claim of each client assertion, the short-lived JWT a Linked billing (beta) back end sends to `auth.claude.com`, must hold exactly the app's **Expected audience**. That value is displayed on the **Client authentication** tab in the Claude Console once the developer clicks **Save** on the client authentication settings. The identity provider is then set to issue assertions with it.